Diego wrote a loop that applies a standard set of add-ons to each of his company's Claude Tag setups. Most calls succeed, but one keeps returning HTTP 400 even though the request body is identical to the ones that work.

His loop uses Update Bundle Plugins (`POST /v1/organizations/claude_tag/bundles/{bundle_id}/plugins`), the beta Claude API method that replaces the Plugins held by a Bundle. One possible cause lies in the Bundle itself: some Claude Tag Bundles are managed in claude.ai, and an API update of such a Bundle returns status 400.

Since the endpoint also uses 400 for other problems, such as `plugin_not_available` and `plugin_limit_exceeded`, Diego reads `error.details.error_code` in the response body first. If the Bundle turns out to be one managed in claude.ai, he removes its `capp_` identifier from the loop.